**When I attach a file in a Claude Desktop SSH session, where does it end up on the server? And is everything kept under `~/.claude`?**

On a Linux or macOS remote machine, message attachments go to `~/.claude/uploads/` in the home directory of the user that Claude Desktop logs in as. Claude Code's own data, session transcripts among it, is kept in `~/.claude/` and in the file `~/.claude.json`, which sits beside that folder rather than inside it.

So no, not everything stays under `~/.claude`. Claude Code and the programs it launches are also able to write to other locations; temporary files, for instance, can land in `~/.ccd/t/`.